Claude Haiku 5.5 and Claude Opus 5 allow thinking to be turned off on the Claude API, within a limit set by the effort level. Thinking is the reasoning Claude does before responding, and effort controls how thorough a response is. At effort `high` and below, disabling thinking works on both models. At `xhigh` or `max` effort, an attempt to disable thinking returns an error.